**Q: Let me check that I understand the OpenShell quickstart for Claude Managed Agents. The agent loop stays with Anthropic, and only the tool calls run on my machine?**

That's right. In the NVIDIA OpenShell quickstart in anthropics/claude-quickstarts, the agent loop runs on Anthropic's servers. The agent's tool calls, such as its bash commands and file operations, run in an OpenShell sandbox on your machine, with one sandbox per session. OpenShell confines each sandbox to what the file `policy.yaml` allows, and that policy is enforced outside the sandbox. The policy covers the sandbox and nothing beyond it: `web_fetch`, `web_search` and MCP servers run on Anthropic's side and never pass through it.